**Q: Ana opens PRs whose commits come from Claude, but `"ALL pr/authors = bot:claude"` doesn't match them in Claude Approvals. Why not?**

The `pr/authors` fact holds more than the committers: it includes the accounts that wrote or pushed a commit and the account that opened the pull request. With `ALL`, the list in your `.claude/approvals.yml` condition has to include every other account in `pr/authors` as well as `bot:claude`, so Ana has to be listed:

```yaml
if: "ALL pr/authors = [bot:claude, 'ana-acme']"
```

Adding her has a side effect. The condition now also matches pull requests that Ana wrote without Claude. Note too that anyone with write access can have a cloud session commit code that can match `bot:claude`.